**Q: We'd like to stop developers from dropping their own skills and hooks into Claude Code at the user or project level, but leave agents and MCP alone. Possible?**

Yes. The `strictPluginOnlyCustomization` managed setting blocks skills, agents, hooks, and MCP servers from user and project sources, and it also stops skills-directory plugins from loading. Set `true` to cover all four types, or pass an array of `skills`, `agents`, `hooks`, and `mcp` values. For your case:

```json
{ "strictPluginOnlyCustomization": ["skills", "hooks"] }
```

It doesn't restrict which plugins users install, and it doesn't reject the CLI flags that sideload plugins, agents, and MCP servers. Pair it with `strictKnownMarketplaces`, the allowlist of marketplace sources, and with `disableSideloadFlags`, which rejects those flags.